**Am I right that Ramp uses Claude Code across a large number of services, and not just on one codebase?**

That's correct. Ramp is the customer featured in Anthropic's article "Fix software bugs faster with Claude," dated October 28, 2025, which says the company uses Claude Code to accelerate delivery across hundreds of services. Claude Code is Anthropic's command line tool for agentic coding, which the article describes as built for autonomous debugging across large codebases. Ramp's example appears under a heading about faster incident resolution, and the article gives no service count more exact than "hundreds."